**Q: I figured the admin write scope for Zoom Tasks includes everything the regular write scope does, so I can create tasks with it. True?**

That isn't what the listing shows. In the classic OAuth scope reference bundled with the Zoom plugin in Anthropic's knowledge-work-plugins repository, `tasks:write:admin` is listed with only one API, "Update task fields". The non-admin scope, `tasks:write`, is associated with two: "Create a new task" and "Update task fields". Its description, "Update or trash tasks", doesn't mention creation, which makes this easy to miss. Of these two scopes, the one listed against "Create a new task" is `tasks:write`.